A quality lead at a plant with shared logins has three complaints about automated tools: replies full of raw data, notes kept in odd places, and approvals credited to whoever happened to be signed in.

The morning-plant-pulse skill in Anthropic's Claude for Manufacturing plugin gives Claude an instruction on each point, all three following the plugin's `shared/replies.md` file. A record handed to another skill is saved and summarised, never pasted as raw YAML. Memory blocks are written where the plant's memory lives. And the name on an approval is asked for, never taken from the account. The overnight chain itself has no approval gates, but it states that last rule among its output instructions, so an account name doesn't stand in for the approver's.